**Overall valuation quality checks, initiating-coverage Task 3**

Initiating-coverage, an equity-research skill in anthropics/financial-services, applies six overall quality checks to its Task 3 valuation. At least two valuation methods must be used, with discounted cash flow (DCF) plus comparable companies as the minimum. The weighting must be explained and appropriate. The result must be a low/base/high valuation range, not just a point estimate. Bull, Base and Bear scenarios must be analyzed, sanity checks performed, and all assumptions documented with their rationale.